A developer for a regional garden-supply retailer has filled in nearly everything for an order-lookup agent and wants to launch it and prove that it reaches the orders server on the store network.

That server is attached through an MCP tunnel, in research preview on Claude Platform. A few steps remain in the Claude Console's **Create session** dialog box for Claude Managed Agents. Under **Credential vaults**, where vaults holding server credentials are listed, he removes any vault that the session does not need. If one remains, he selects the checkbox confirming that he is authorized to use it. Clicking **Create session** then saves the agent and opens the session.

To test the connection, he asks the agent to use one of the MCP server's tools, for example "Look up yesterday's orders with the orders tool." A working setup shows a tool call followed by its result.